**Who holds which responsibility in an end-customer ZDR application**

Four parties take part when a Claude Platform vendor's customers, called end customers, apply to Anthropic for zero data retention (ZDR) on Covered Models. This arrangement applies only to vendors that Anthropic told to work this way.

**The vendor's serving organization** must hold a Legacy ZDR arrangement, which is what actually provides ZDR. An organization without one asks its Anthropic account team.

**The vendor's admin** accepts the **Platform Zero Data Retention terms** in the Verification Portal at portal.anthropic.com. These terms extend the Legacy ZDR arrangement to the Covered Models that they cover. Before starting, the vendor should find out who is able to accept them and how to open the portal. Accepting the Enterprise Frontier Safeguards terms is no substitute, and if the Platform terms don't appear, the account team is the contact. Once they are accepted, the vendor confirms that access is on and leaves every end customer's traffic where it is until that customer's approval has been checked.

**The end customer** applies in the Verification Portal from an enrollment link that the vendor sends.

**Anthropic** reviews each application, a process that can run for several weeks. Its approval determines which end customers may use ZDR on the covered models.

The vendor's work divides by frequency. Separating traffic into workspaces and accepting the terms happen once, normally in that order. The remaining work repeats for every end customer: creating a user profile, sending the enrollment link, checking for approval, and moving the traffic.